**Audience for the Sign in with Claude JWT**

*Our identity provider is asking what audience to stamp on the token my server presents to `auth.claude.com`. Do I guess the hostname?*

Don't guess. Open your app's **Client authentication** tab and copy the value labeled **Expected audience**. The token's `aud` claim must be that value.

The token you describe is a client assertion: a short-lived JSON Web Token (JWT), issued by your identity provider, that a Sign in with Claude app can use to authenticate itself to `auth.claude.com`. Where you obtain the JWT depends on your platform. An assertion isn't the only arrangement: an app with a client secret sends that secret instead, and a public client has no assertion at all. Sign in with Claude is in beta, so parameters and behavior can change.